**Q: I saw "Claude Plays Minecraft" mentioned in the anthropics/cwc-workshops repo. What exactly is the "Layer 1" bot server?**

Layer 1 is the bot server of the Agent Battle workshop, kept under `agent-battle/bot/`. It is a mineflayer bot (a player controlled by code) connected to a vanilla Minecraft server. The bot exposes a small HTTP seam with two endpoints: `GET /state` reports what the bot sees and carries, and `POST /action` tells it to do something. That seam is meant to be driven by a Claude tool-use loop. The bot server is open-source so that audience members can join the same server during demos. Agent Battle is a workshop demo that is not maintained and does not accept contributions.